A watchdog in a podcast-transcript cleanup pipeline raises an alarm whenever a minute passes without a new spend update from the agent. It fires constantly, even though the jobs finish fine.

The watchdog assumes a rhythm that doesn't exist. A Claude Managed Agents (beta) session emits `session.usage`, the event carrying its cumulative usage snapshot, on idle transitions and never on a timer. There are two moments to expect it. The first is immediately before the session goes idle, and this happens for any stop reason. The second is when a thread pauses at a session budget, the spend cap that can be set on a session.

A long quiet gap between `session.usage` events is therefore normal while the agent works. The developer should drop the timer and look for actual problems in `session.error` events.